A machine shop runs its quoting agent's environment on a computer beside the CNC mills, where the part drawings are stored. The TypeScript developer has found the calls that create and list environments, but not the ones for the side that the shop hosts itself.

Claude Managed Agents (beta) puts those in Environment Work, the SDK resource for self-hosted environments. It is not a top-level resource; it is nested under environments, with the same names in Python and TypeScript:

```
client.beta.environments.work.poller
client.beta.environments.work.stats
client.beta.environments.work.stop
```

Alongside these, `client.beta.environments.work.worker(...)` is a factory that returns the self-hosted worker class, `EnvironmentWorker`, which TypeScript also provides from `@anthropic-ai/sdk/helpers/beta/environments`. Since the calls fall under `client.beta.environments.*`, the SDK adds the `managed-agents-2026-04-01` beta header automatically.